When a task in Claude Cowork depends on a workbook in Microsoft 365, a deck in Google Drive or actuals in NetSuite, Cowork can work with those systems directly, with permissions and access staying under the user's control. These links to outside systems are called connectors, and the place to set them up in Cowork is Customize → Connectors.